The carousel template in the widget-templates reference of the `build-mcp-app` skill (mcp-server-dev plugin, anthropics/claude-plugins-official) is an MCP app widget for showing several items with actions, such as product picks or search results, in a horizontal scroll rail. Its `.rail` element is a flex container that scrolls sideways with the scrollbar hidden, and each `.card` has a fixed width of 220px.

```css
.rail { display: flex; gap: 10px; overflow-x: auto; padding: 12px; scrollbar-width: none; }
.rail::-webkit-scrollbar { display: none; }
.card { flex: 0 0 220px; border: 1px solid #ddd; border-radius: 6px; padding: 10px; }
```